# Writing plain text without a block array

A developer sending only text to the Claude API does not have to wrap it in a typed block. The long form is an array of content blocks, each labeled with a `type`:

```json
{"role": "user", "content": [{"type": "text", "text": "Hello, Claude"}]}
```

Passing a bare string gives the same message, because the API treats it as a single `"text"` block:

```json
{"role": "user", "content": "Hello, Claude"}
```

Both forms are valid values for the `content` field of each item in `messages`.